To find out which files belong to a particular Managed Agents session, a PHP application scopes a file listing to that session's ID and includes the `managed-agents-2026-04-01` beta in the request. The argument that receives the session ID is called `scopeID`, and the beta goes into the `betas` array. Both are passed to `$client->beta->files->list()` in the Claude PHP SDK, as in this example where `$session` is an existing session.

```php
$sessionFiles = $client->beta->files->list(
    scopeID: $session->id,
    betas: ['managed-agents-2026-04-01'],
);
```